While designing the users table for a houseplant-swap marketplace, a developer sizes the external ID column at 36 characters, lowercases values before saving, and plans to split them on dashes.

All three choices conflict with signing in with Claude, which is in beta. The identifier is the `sub` claim in the ID token, and an app treats it as an opaque, case-sensitive string of up to 255 ASCII characters. The column should hold 255 characters, keep the original case, and store the value unparsed.

`sub` is stable for a person's Claude account within one OAuth app, so it can recognize a returning member. It is also pairwise: every app receives a different `sub` for the same account, including the developer's own other apps. A second app from this developer couldn't match members by comparing `sub` values.